**Is there a version token I can compare to confirm that a directory listing and my cached skill entry come from the same server state? I'd like to merge them when they match.**

There isn't one. SEP-2640, the MCP Skills Extension (Final, created 2026-04-23), defines no shared version or cache token linking a `resources/directory/read` result to a skill entry, so a host cannot tell whether both describe the same snapshot.

Keep them separate. The entry's `resources` manifest is authoritative for what the host may read under its current approval. A directory read is a live observation, and it may run ahead of the manifest or lag behind it. Hosts MUST NOT treat the directory result as extending the manifest. When the two differ, refresh the entry with `skills/get` instead of merging.